**Checking that the saved credentials reach the collector**

An observability lead named Tomasz suspects that the headers saved for his team's telemetry destination are wrong. So far he has been hand-building requests from his laptop with headers copied from memory, and these prove nothing about what is actually registered.

The beta Claude API endpoint `POST /v1/organizations/telemetry_destinations/{destination_id}/test` fits his problem. It sends one test span, named `anthropic.test`, to the destination using the headers registered for that destination, and then reports how the destination answered. Tomasz can search his collector for the name `anthropic.test` to find the span.

The span goes out once, without retries, so each call reflects a single delivery attempt. To try again after changing something, he makes a new request, leaving 10 seconds between tests of the same destination to avoid a possible 429.